**Is Claude Code a flat fee per developer, or does it depend on how much we use it?**

*Someone on my team said every developer costs the same each month. I'm trying to put a number in a spreadsheet.*

Your colleague's assumption doesn't hold for API billing. Claude Code charges by API token consumption, so what one developer costs can differ a lot from what the next one costs. The spread comes from which models they select, how large the codebase is, and how they work. Running several Claude Code instances at once or driving Claude Code through automation are examples of usage patterns that change the total.

Subscription plans are priced separately. If your developers are on Pro, Max, Ultra, Team, or Enterprise, the plan prices are published at claude.com/pricing.